A bootcamp instructor wants an example of defining a record's fields once and deriving the "new", "edit" and "stored" versions from it. The Canopy build plan in Anthropic's archived `riv2025-long-horizon-coding-agent-demo` repository does this with Zod schemas for projects, issues and sprints. A Create schema holds the input fields. The Update schema is the Create schema with `.partial()`, which makes the fields optional; issues and sprints then add fields with `.extend()`. The full entity extends the Create schema with `id` and more, then merges `TimestampFields`.

```typescript
export const TimestampFields = z.object({
  createdAt: z.string().datetime(),
  updatedAt: z.string().datetime(),
});

export const UpdateProjectSchema = CreateProjectSchema.partial();

export const UpdateSprintSchema = CreateSprintSchema.partial().extend({
  status: SprintStatus.optional(),
});

export const SprintSchema = CreateSprintSchema.extend({
  id: z.string().uuid(),
  status: SprintStatus.default('future'),
  completedAt: z.string().datetime().optional(),
  velocity: z.number().default(0),
}).merge(TimestampFields);
```

`TimestampFields` contributes `createdAt` and `updatedAt`, both datetime strings.